A school district's scheduling assistant builds timetables with a solver that runs for several minutes. The solver's logs show a finished timetable, yet the chat never mentions it. The developer's loop has the familiar shape: call the Claude API, run any tools, and quit when `stop_reason` is `end_turn`.

That exit test breaks with async tools, where the application answers a slow custom tool call at once with a running result (`"status": "running"`) and sends the real output later as a late result. Claude can finish its turn, with `end_turn` and no tool call, while the solver call is still open. A loop that quits at that moment never delivers the timetable.

The fix is to track which async calls are still running and to exit only when none are. After an `end_turn` with the solver still running, the loop waits for its result and sends it in a `user` message.